Claude Code 2.1.319 changed the message that Claude receives after safeguards stop a subagent. Claude is now told to do one of two things: retry with a narrower prompt, or tell the user. This replaces the earlier direction, under which Claude would do the subagent's work itself.